A factory's software team wants Claude to query maintenance records and spare-parts stock, each served by an internal MCP server in its own network segment. The developer has allowed every Anthropic hostname and asks which fixed port to open between segments.

No single port applies. In the MCP tunnel stack for Claude Enterprise, the component that talks to your MCP servers is `mcp-proxy`, the stack's proxy. It makes those connections at runtime, and their ports and protocols are whatever you configured in your routes.

The developer reads through the routes, notes the port and protocol for the maintenance server and for the parts server, and requests an internal rule from `mcp-proxy` to each. These paths are separate from the TCP 443 connections that `tunnel-client` and `setup` make to Anthropic, so the ticket lists them as their own entries.